**Sent Claude a contract and an amendment. A citation says `document_index: 1`, so that's the contract, the first one?**

No, it is the amendment. The Claude API numbers documents from 0, so the first document in the request is `document_index` 0 and the second is 1. Page numbers in PDF citations start at 1, which makes the two easy to confuse.

Each citation also includes `document_title`, so you can check the match at a glance. Both fields appear on all three citation types: `char_location` for plain text, `page_location` for PDFs and `content_block_location` for custom content. One Python lookup therefore covers them all, where `my_documents` is your own list in request order and `citation` is a parsed citation dict:

```python
source_doc = my_documents[citation["document_index"]]
label = citation["document_title"]
```